Silence is the only symptom. A shipping port's Elixir service, which talks to the Claude API through a hand-written HTTP client, asks for long berth-planning summaries. Some calls fail with no error body and no response from Anthropic, and the delay before failure changes from one day to the next.

An idle connection is a likely cause. Some networks drop connections that sit idle, after a period that varies, and the request can then fail or time out without a response.

Setting a TCP socket keep-alive can reduce the impact of these idle timeouts on some networks, though not necessarily on all of them. The Anthropic SDK sets that socket option itself. A direct integration like this one can set keep-alive in its own code. For long-running requests, especially those over 10 minutes, the streaming Messages API or the Message Batches API is also worth considering.